**Comparing the five descriptive chapters of a cim-builder CIM**

Between the Executive Summary and the Financial Overview, a Confidential Information Memorandum (CIM) drafted with cim-builder has five chapters. The skill belongs to the Investment Banking plugin in Anthropic's anthropics/financial-services repository. Some chapters sit close in subject, so comparing them shows where a topic belongs.

**Company Overview and Industry Overview.** The first is about the business: key differentiators and competitive advantages, the business model and revenue streams, products and services, mission and value proposition, and history and founding story. The second is about its market: barriers to entry, the regulatory environment, the competitive landscape, trends and tailwinds, and market size and growth dynamics expressed as TAM/SAM/SOM (total addressable, serviceable addressable and serviceable obtainable market).

**Growth Opportunities and Operations.** Both touch technology. Technology investments go under Growth Opportunities, together with organic levers (new products, markets, pricing), M&A or add-on opportunities, operational improvements and white space analysis. Technology and systems go under Operations, together with organizational structure, key personnel, facilities and geographic footprint, and supply chain and vendor relationships.

**Customers & Sales.** This chapter opens with a customer overview by number, segment and geography. Top customer analysis follows, and it is anonymized if the deal is pre-LOI, meaning before the letter of intent. The remaining items are customer concentration and retention metrics, the sales process and go-to-market strategy, and pipeline and backlog.